A festival organizer finishes a long planning call with six volunteers. A week later she can't recall who said what, which tasks came out of it, or whether the venue choice was settled.

Minutes Conversation Memory, a Claude marketplace plugin that keeps conversations as the user's own markdown files, produces diarized speaker labels, which mark who was speaking, along with structured action items and decisions. It also offers policy-safe search over that markdown, so she can look up the venue discussion within the plugin's access rules.

The same files carry controls. Minutes records consent provenance in every file, and it applies sensitivity gating that agents must respect, according to its listing. An AI agent helping the organizer look through her notes works within that gating.